A conversation in Claude Code can turn into a task or a decision partway through. The Baton plugin instructs Claude to notice that point and to define the task ahead of any research or action. Claude is to read back the earlier work and decisions, then record a goal and a criterion that can be checked. Baton packages these instructions in its `baton-task` skill.